Conflicting or thin inputs do not stop a quote in the claude-for-manufacturing plugin, provided the quote discloses them. Suppose a delivery date appears as "2026-11-03" on one page and "week of Nov 10" on another, and the quote depends on it: one value is chosen and named, and the alternative is stated outright. Suppose quantity breaks were asked for but `quantities` captured a single entry: that entry is quoted, with a statement that the breaks were missed. The intake form contract sets these rules for `quote-build`, the first applying to entries in `ambiguous_register`.